Continuing a listing of an organization's Claude Tag Slack workspaces from where an earlier request stopped requires keeping `include_inherited` unchanged, because a request with a different value cannot be resumed by the earlier cursor. This rule governs the `page` cursor of the Claude API's beta List Slack Workspaces operation, which is served at `GET /v1/organizations/claude_tag/slack_workspaces`.